A non-Anthropic model entry stopped invalidating an organization's entire Claude Desktop configuration on 2026-08-17; the app ignored that entry and issued a warning. In the same release, a bad connection value produced a report naming the field while the remaining settings kept working. Both behaviors came from the change to served configuration handling for third-party (3P) deployments in v1.32352.0.